Drivers asking an electric car's dashboard app for a charging stop should see one short line, such as "Checking stations near your route", while the agent on Claude Sonnet 5.6 runs its lookups. The developer's first idea is to take the model's reasoning after each lookup and cut it to fit the display.

That reasoning is interleaved thinking, which happens between tool calls. A Messages API request can make it readable with `thinking={"type": "adaptive", "display": "summarized"}`, but the text is reasoning about results, which this dashboard is meant to keep off the screen.

Progress updates are the Claude Platform feature for this goal. They fit a product that wants a status line for users between calls and no reasoning on screen. Interleaved thinking serves another need, letting the agent adjust its next step to what a tool returned.